**Choosing how to invoke `/claude-api latency-optimize`**

The `/claude-api latency-optimize` subcommand shortens the time per completed task in code that calls the Claude API. The text after the subcommand is the request, and its wording decides what happens.

*To see what is slow without touching files,* type the subcommand alone. It profiles the code, describes a few fitting changes and leaves them unmade. If nothing in the project calls the Claude API, it says so and asks which code is meant.

*To have edits made,* say "make it faster" in any words. Changes are then written as uncommitted edits. The exception is a change that raises cost: it stays a proposal with a price attached until you have picked a cost limit that covers it.

*To test your own idea,* name it, as in "try caching and a smaller model". That idea becomes the scope.

*To get an answer,* ask a question such as "is fast mode worth it for us?". No code is edited, and the reply ends with one priced offer to measure.

*To get a list,* write "just list the levers" or "links are all I need". The reply holds only the options or links.

*To reach a number,* give a target like "p90 under 10 s". The metric and percentile are read from those words, and the data is checked for enough tasks to show that percentile.

*To leave it working alone,* say something like "find what you can, I'm out for two hours, keep it under fifty dollars". The amount is consent to spend up to that figure, and the two hours bound the run as well. Without an amount, the unbilled work is completed and the paid measurement waits as a single step for approval.